**DV360 spend looks off against the flight. Which skill in the Automations.app plugin?**

Use `dv360-budget-pacing`. It belongs to the Display & Video 360 Skills - Automations.app plugin in the Claude marketplace, a set of 12 AI agent skills for Google Display & Video 360 (DV360). The plugin's listing says this skill diagnoses budget pacing at two levels, the insertion order and the line item, and that it does so using a flight-aware spend forecast, meaning a forecast of spend that takes the flight into account. The listing describes its role as diagnosis of pacing at both of those levels.